**`managed_settings_resolved`, `plugin_loaded` and `mcp_server_connection` before gateway sign-in**

`managed_settings_resolved`, `plugin_loaded` and `mcp_server_connection` are among the startup events that Claude Code can log through OpenTelemetry before a developer signs in. When Claude Code opens a session signed out of a Claude apps gateway, for example after the gateway ends the sign-in, these events don't carry the gateway identity. They have the anonymous `user.id`, a random identifier kept in `~/.claude.json`, and they have no `identity.source` attribute.